**Q: I assumed the content-creation skill in the Marketing plugin for Claude was just a blog-writing tool. Am I wrong about that?**

A: Yes, it is broader than blogs. The content-creation skill in Claude's Marketing plugin drafts marketing content across channels. Blog posts are one of six formats it covers, and the other five are social media, email newsletters, landing pages, press releases and case studies. The plugin's listing recommends the skill when you are writing any marketing content. It is one of eight skills in the plugin and sits alongside draft-content, a separately listed skill that covers the same six formats and is described as adding channel-specific formatting and SEO recommendations.